Changing how a Zoom whiteboard is shared goes through the share setting endpoint, and an app can use either of two scope strings for it: `whiteboard:update:share_setting` or `whiteboard:update:share_setting:admin`. Those values are taken from the granular OAuth scopes reference, which matches Zoom API endpoints to scopes and belongs to the oauth skill of the Zoom plugin, a partner-built Claude plugin in Anthropic's knowledge-work-plugins repository.